**Closing the browser and the desktop after a combined run (TypeScript)**

An agent that drives a browser and a desktop through the beta toolsets of Anthropic's TypeScript SDK holds two instances, and both should close even when the run throws. Wrap the streaming loop in `try` and call each `close()` from `finally`. In this code, `MyBrowser`, `MyDesktop`, their arguments and `messages` are your own. `runToolsEagerly: true` allows a call to begin before the response ends, and `client.beta.messages.toolRunner` drives the loop.

```typescript
const browser = new MyBrowser(backend, { urlPolicy });
const desktop = new MyDesktop(display, { confirm });
try {
  const runner = client.beta.messages.toolRunner({
    model: "claude-opus-5-6",
    max_tokens: 1024,
    tools: [browser, desktop],
    messages,
    stream: true,
    runToolsEagerly: true
  });
  for await (const stream of runner) {
    console.log(await stream.finalMessage());
  }
} finally {
  await Promise.all([browser.close(), desktop.close()]);
}
```